**Why is there a lag between calling abort and my custom spawn function's `signal` firing? I assumed the TypeScript Agent SDK fired it immediately.**

It doesn't fire immediately. Once `Options.abortController` aborts, the SDK first closes the spawned process's stdin so that the Claude Code CLI can shut down cleanly. The `signal` field of `SpawnOptions`, the object passed to your `spawnClaudeCodeProcess` function, is aborted afterward: up to about two seconds later, or up to seven seconds later on Windows.

If you need to react at the moment the caller aborts, listen on your own `Options.abortController.signal` instead. Your spawn function can reference that controller from its enclosing scope, so define the controller where the function can see it.